Jawa et al. (Front Immunol 2020) is a consensus on immunogenicity risk assessment. It holds that the root cause of anti-drug antibodies is a T-cell-dependent response whatever the driver, be it aggregates, host-cell proteins, impurities, immune modulation from target engagement or the sequence of the drug itself. The binder-gauntlet thresholds reference in anthropics/life-sciences cites this consensus and names NetMHCIIpan 4.x (DTU, academic licence) and IEDB tools as HLA-II predictors.